**My plugin deploy script can upload but can't read plugins back. What did I miss?**

*The key has `write:plugins`. After uploading a version I want to read the plugin's settings to confirm.*

The key is missing `read:plugins`. On a Claude Enterprise Admin API key, write and delete scopes don't cover read endpoints. `write:plugins` lets the script upload plugins and versions and change installation settings, but reading plugins and their settings, or downloading plugin files, takes `read:plugins`. Select both scopes for the key.

The same rule applies to other pairs, such as `read:members` with `write:members` or `read:spend_limits` with `write:spend_limits`. There is a single exception: `write:ip_allowlist` both reads and replaces the organization's IP allowlist (those endpoints are in beta).